**`agent.message` as an `event_deltas[]` value**

`agent.message` is one of the two values of the `event_deltas[]` query parameter on Stream Session Thread Events, a beta Managed Agents endpoint of the Claude API. Requesting it streams `content_delta` fragments of the agent's message while that message is being produced.

```
GET /v1/sessions/{session_id}/threads/{thread_id}/stream?event_deltas[]=agent.message
```

The fragments are a best-effort preview. When the final event is produced, it contains the complete content.